**Which Claude Code plugin handles `.java` files**

Files with the `.java` extension have language server support in Claude Code through one of Anthropic's own plugins. The server behind that support is Eclipse JDT.LS, which offers code intelligence and refactoring for Java. In the `claude-plugins-official` repository on GitHub, the plugin is called jdtls-lsp, and `.java` is the only entry in its list of supported extensions.